When a server signals `list_changed`, the MCP Inspector's default reaction is just to flag an indicator. To have the tools, resources and prompts lists reload on that signal, set `autoRefreshOnListChanged` to `true` in the server's catalog entry. On load, the Inspector by default also gathers all pages of each list together. The web client can fetch page by page instead, while the TUI cannot and loads each list completely. The switch for page-by-page fetching is `paginatedLists`, which defaults to `false`.